Customers of a white-label legal-research tool can type their own number for how many tokens Claude may spend reasoning. Some numbers make requests fail, and Sunniva, who handles support, wants to know which ones.

The number is `budget_tokens`, from extended thinking on the Claude API (deprecated, for earlier models). Three size problems each return a 400 `invalid_request_error`:

- The budget is under 1,024. Set it to 1,024 or more.
- The budget is equal to or larger than `max_tokens` while interleaving (thinking between tool calls) isn't in effect. Raise `max_tokens` or lower the budget.
- The request sends the `interleaved-thinking-2025-05-14` beta and the budget is larger than the model's context window. Lower it to the context window size or less.

Since all three share a status code and error type, Sunniva tells them apart by the message text.